For a Claude Files API file with no expiry, there are two possible results: `expiresAt` comes back as `null`, or it does not come back at all. The `null` result is what `$client->files` gives in the Anthropic PHP SDK, version 0.43.0 or later, when no beta header is sent, and that is the recommended way to call it. The field is returned only for files with an expiry when the request carries the beta header `files-api-2025-04-14`.